**`claude_proj_` project IDs**

The `claude_proj_` prefix marks the ID of a classic claude.ai project, the kind that bundles chats. An example is `claude_proj_01KGp4eZNug9ri4kE35RSppq`. This ID differs from the one in the project's claude.ai URL. Three sources supply it for requests to the Admin API project tag endpoints, which are in beta for eligible Claude Enterprise organizations: a CSV export in claude.ai, the Analytics API and the Compliance API.